**Knowing when a session's GitHub pull request is ready**

To tell whether a GitHub pull request from a Claude Code background session is ready for your review and merge, wait for passed checks with no blocking review; agent view marks that status by turning the number green. Pending checks, pending review, and failed checks all share yellow. A merged pull request turns purple, while a draft or closed one is grey. These colors apply to the `#1234` label at the right edge of a row in the research-preview `claude agents` screen.